**Events that refer to an already closed content block**

A gateway relaying a stream to Claude Code may encounter events that mention a content block after that block's `content_block_stop` has gone by. Such events can look out of place, but the gateway should neither drop nor rewrite them, because Claude Code depends on getting them exactly as the upstream emitted them. This pattern can occur when the upstream is Amazon Bedrock and a Bedrock guardrail has blocked the reply.